A server that grows more capable while its builder ships nothing new is what Anthropic means by a layer that compounds. The growth comes from more clients adopting a spec and more extensions landing in it. One remote server already reaches each compatible client across deployment environments, with auth, interactivity and rich semantics left to the protocol. Anthropic's April 22, 2026 argument is that this layer, critical as production agents move to the cloud, is the Model Context Protocol (MCP).